After losing a WebSocket to Zoom, a client can wait progressively longer between retries: 1 second multiplied by 2 to the power of the attempt count, plus `Math.random() * 1000` milliseconds, capped at 30 seconds. Retrying stops once 10 attempts have been made. This technique is exponential backoff with jitter, and the Zoom plugin's `connection.md` guide in anthropics/knowledge-work-plugins recommends it through its `ReconnectingWebSocket` class, which starts from these settings:

```javascript
this.reconnectAttempts = 0;
this.maxReconnectAttempts = 10;
this.baseDelay = 1000; // 1 second
this.maxDelay = 30000; // 30 seconds
```